# Organization settings or device policy for Claude artifact apps?

Admins on Claude Team and Enterprise plans have two places to control the beta feature that installs artifacts as apps. Both can be in force at once, and where they differ, the stricter one applies.

**Use organization settings when** you want to turn the feature on, or to decide what members can do under your organization. Go to Organization settings > Artifacts, where the three switches are Install as app, App permissions, and Full access to the computer. If they aren't listed, the beta hasn't arrived for your organization. Expect up to about an hour for a change to land. Their reach has a boundary: they apply only while your organization is the one selected in Claude.

**Use device policy (MDM) when** personal accounts on company computers should be covered too, because its keys apply to every account on the computer. The keys can't enable anything. Setting one to false on macOS or DWORD 0 on Windows turns off installed apps, app permissions plus full access, or only full access, depending on the key. The off state takes up to about five minutes, and reversing it needs a restart of Claude Desktop.

**What turning a setting off does.** Open apps close and the programs they started stop. Installed apps and the permissions people gave remain, and they work again once the setting is back on. Several cases are exceptions:

- An offline computer can keep its last organization setting.
- A program started by an app can keep running if it separated itself from the app, or when the user selects another organization.
- Limiting sign-in to listed organizations with `forceLoginOrgUUID` doesn't stop a previously installed app from opening.